**Seeing who launched whom**

Elena, a data engineer, asked Claude Code to investigate a failing pipeline. Her helpers started helpers of their own, and she has lost track of which one is working for which. A row under her prompt shows `(+3)`, and she doesn't know what it counts.

The subagent panel answers both questions. In the terminal, Claude Code shows nested subagents, those spawned by other subagents, as a tree in the panel below the prompt input. Each row that still has descendants in the panel carries a `(+N)` count of them, so Elena's `(+3)` means three descendants of that subagent are still in the panel. When she opens a row, she sees that subagent's siblings and its direct children, along with a path back to `main`, the main conversation.